A founder of a lending startup expects loan applications to climb but does not want to hire a much larger review team, and he asks whether any lender has handled that kind of growth. In Anthropic's case study of Inscribe, a representative of a leading fintech client described such a result: "We've increased our loan application processing capacity by 70 times without adding headcount with Inscribe's AI Risk Agents." Those agents are Inscribe's Claude-powered tools for fraud detection, document verification, and risk analysis. The representative called the change transformative for business growth and customer satisfaction. The case study presents the 70x increase in output as a result from one client example, not as a figure for all of Inscribe's customers.